A US K-12 district that expects more than 500 staff to move into its Claude for Teachers organization has to act before migrating accounts, because 500 seats is the starting limit. The admin should compare the expected number of migrating accounts with the seats available. If more are needed, the admin opens Organization settings > Members and clicks "Request more seats."